**Global flags of `mcpdo`**

The global flags of `mcpdo`, the experimental MCP Inspector connection client, are `--format`, `--plain`, `--connection` / `--conn`, `--catalog` / `--config` and `--stored-auth-only`. Each may be written before or after the subcommand, as long as it comes before any `--`. The `@name` shorthand, which picks a named connection, has a stricter rule and must come before the subcommand.

```bash
mcpdo --conn my-server tools/list
mcpdo @my-server tools/list --format json
```